**Isn't `allowed_callers` only for the newer web search versions?**

*I believed the 2025 version of Claude's web search tool had no such field.*

Every version of the web search tool accepts `allowed_callers`, including `web_search_20250305`. The field controls how Claude reaches the tool: by calling it directly, or from code execution through dynamic filtering, where Claude writes and runs code that filters results before they enter the context window.

What changes between versions is the default. On `web_search_20260209` and later, it is `["code_execution_20260120"]` instead of `["direct"]`. To get direct calls on a newer version, set the field yourself:

```json
{"type": "web_search_20260209", "name": "web_search", "allowed_callers": ["direct"]}
```

Models that don't support programmatic tool calling need that setting, and the API returns a 400 error without it. Dynamic filtering is available with Claude 4.6 and later models and Claude Mythos Preview.